"Using CLAUDE.md files: Customizing Claude Code for your codebase," Anthropic's guide of November 25, 2025, recommends three techniques beyond configuring the CLAUDE.md project file. The first is keeping context fresh by running `/clear` between distinct tasks. The second is using subagents, which keep isolated context, for distinct phases of work. The third is creating custom slash commands, which store repeated prompts as markdown files.